One empty result from a Gmail label search is not enough evidence to tell a business owner there are "no messages". A mail-reading skill should compare that result with the message count that `list_labels` gives for the label. When the count shows messages and the search shows none, the fault lies in the query. Anthropic's Small Business plugin sets out this cross-check, to be applied every time, in its Gmail inbox traps guide.